Protected health information (PHI) doesn't belong in Code sessions, Cowork sessions, or home-screen messages (each starts a Cowork session by default) when Microsoft Foundry is the inference provider for Claude Desktop on third-party (3P), the deployment mode with an organization-configured provider. Anthropic's API through Microsoft Foundry qualifies as an Eligible Service once the HIPAA configuration is enabled, and it needs a BAA with Anthropic. Two products remain outside that eligibility on Microsoft Foundry even when the configuration is on: Claude Code and Cowork.